How can transcripts arrive on their own, with no polling loop against the Compliance API? The answer for a Claude Enterprise organization is to let Anthropic initiate the delivery. For each governed request, Anthropic sends a signed HTTPS `POST` with the conversation transcript to a URL that an administrator configures. A server at that URL that approves everything unconditionally and stores each payload becomes a real-time archive. The feature behind it is Inference hooks, run with an always-allow server.